**Q: Just installed Claude for Small Business. Now what?**

Get onboarded. In the Claude for Small Business plugin you do that by running the onboarding command:

```
/smb-onboard
```

Typing "set me up" does the same thing if you prefer plain language. During onboarding Claude learns about your business and helps you connect the tools you use. The plugin's marketplace listing puts the order simply: install first, then ask Claude to help you get onboarded.